Yusuf is designing participant tiles for a telepresence display in a newsroom. Each tile needs a name, a badge for whoever runs the session, an audio indicator, and a way to reach that person's camera picture.

One object supplies all of this in the Zoom Video SDK for Linux: `IZoomVideoSDKUser`, which represents an individual user. The singleton-hierarchy guide in the partner-built Zoom plugin (anthropics/knowledge-work-plugins) lists these methods:

```cpp
const char* getUserName();
const char* getUserGuid();
bool isHost();
bool isManager();
IZoomVideoSDKRawDataPipe* GetVideoPipe();  // Level 4
IZoomVideoSDKAudioStatus* getAudioStatus();
IZoomVideoSDKRawDataPipe* GetSharePipe();  // Level 4
```

Yusuf fills the label with `getUserName()`, sets badges with `isHost()` and `isManager()`, and builds the indicator from `getAudioStatus()`. `GetVideoPipe()` and `GetSharePipe()` both return an `IZoomVideoSDKRawDataPipe*` and lead down to Level 4 of the hierarchy, where you subscribe to raw video or share data from a specific user. Those two method names begin with a capital G.